Federated connections let Claude Tag reach an organization's systems with a short-lived signed identity token. They work in Slack channels, where Claude acts under the organization's agent identity rather than as any person. They don't work in one-to-one direct messages from members who have connected a Claude account, because such messages run under the individual's own account.